**A teammate says changing effort partway through a chat always throws away the prompt cache. True for Claude Fable 5.1, Opus 5.5, and Opus 5?**

Not if you change it per message. Effort is the parameter that controls how many tokens Claude spends on a response. Claude Fable 5.1 and Claude Opus 5.5 both support changing it mid-conversation with a per-message `output_config`, and that method preserves the prompt cache. Claude Opus 5 supports the same thing on supported platforms.

One exception applies to Claude Opus 5: combining a per-message effort change with `thinking: {"type": "disabled"}` returns a 400 error. Omit the `thinking` field or send `thinking: {"type": "adaptive"}` when you plan to change levels on that model.